**Q: A teammate says the Python tutorial client for Claude Managed Agents async tools handles any session. It deploys in the background and asks for a release note. Is it really that general?**

It isn't. That program, written for the Managed Agents beta, rests on three assumptions: the agent makes a single call to the custom tool `deploy`, there is no budget, and no other call waits on you. Its stream handler for tool calls shows the limits:

```python
case "agent.custom_tool_use" if event.name == "deploy":
    threading.Thread(target=deploy, args=(event.id, event.input)).start()
    send_message("While that runs, draft the release note.")
```

Here `deploy` runs the tool and returns its result, and `send_message` posts a `user.message`. Only calls named `deploy` match, and each match sends the release note request, so a second call would repeat it.